**When I reconcile usage, should failed message thread calls be booked as spent tokens?**

Not for the five thread error codes. On the Claude Messages API, a request with the beta `thread` field (header `message-threads-2026-08-12`) can be rejected with `thread_not_found`, `thread_fingerprint_mismatch`, `thread_already_continued`, `thread_continue_in_flight` or `thread_unsupported_request`. Each rejection happens before the model runs, so it consumes no tokens.

The stored conversation is also left exactly as it was: the messages in the rejected request were not appended to it. After you fix the cause, those messages still need to be sent, either in a corrected continue request or as part of a full replay in a new create request, depending on which code you received.